Taskaid, a personal workspace for task management and day planning listed in the Claude marketplace, uses OAuth to sign Claude in. During this sign-in, the user approves the access that Claude receives. The connection can be ended whenever the user chooses: the place to disconnect Claude is Taskaid's own Settings.